Three inputs go into a gateway test in self-hosted Claude Managed Agents: a dedicated settings file, the ID of an agent the MCP gateway permits, and the address to send tokens to. A root-owned signing key adds one more requirement, which is running under `sudo`. The three inputs map to `-config`, `-agent` and `-url` on `./cma-server check-gateway`, the command that sends the gateway valid and invalid agent identity tokens. With a root-owned key, it looks like this:

```bash
sudo ./cma-server check-gateway -config check-gateway.yaml -agent agent_011CYm1BLqPXpQRk5khsSXrs \
  -url https://mcp-gateway.example.com/tickets
```